**Checking whether a Claude API Message Batch has finished**

After sending a batch of Message creation requests to the Claude API, a caller can poll to learn when that Message Batch is complete. Repeated calls suit this purpose, since the retrieval endpoint is idempotent. Its response includes a `results_url` field, and a request to that URL gives access to the batch's results. The endpoint is Retrieve a Message Batch, called with the batch's identifier in the path:

```
GET /v1/messages/batches/{message_batch_id}
```